`enabledPlugins`, a Claude Code setting, refers to a plugin by its marketplace entry name when that name differs from the `name` in the plugin's `plugin.json` manifest. For example, if the manifest's `name` is `deploy-tools` and a marketplace entry lists the plugin as `release-kit`, then `enabledPlugins` uses `release-kit`. The entry's `strict` field does not affect this. The manifest name still has a role in that situation, since the plugin's components are namespaced under `deploy-tools`.